**Q: Our Claude connector is already live with dynamic client registration. I assume moving to a client secret that Anthropic stores is just a setting I flip in the portal?**

It isn't self-serve on a published listing. Switching from another sign-in method, such as Dynamic Client Registration (DCR), to Anthropic-held client credentials (`oauth_anthropic_creds`) needs Anthropic's involvement.

Email `directory@anthropic.com` with your listing's name and its exact server URLs. Leave the client secret out of the email. Once Anthropic confirms, save the change in the developer portal: open the listing's submission detail page, go to **Connection & authentication**, and click **Edit authentication** or **Author authentication**. Anthropic-held credentials are tied to exact server URLs, so a listing with a URL pattern can't use them.